Token exchange is rejected by every rule that points to an archived federation issuer, meaning an external OIDC identity provider registered with an Anthropic organization. Someone managing the organization with the Anthropic Terraform provider can check for that state by reading the issuer through the `anthropic_federation_issuer` data source and seeing whether its `archived_at` attribute has a value.

```hcl
output "issuer_archived_at" {
  value = data.anthropic_federation_issuer.idp.archived_at
}
```